An application serving several users through the Anthropic Python SDK should not share a conversation thread, or the objects handed to it, between them. If one piece of code changes an object after passing it in, the change can show up in a later request, even an automatic resume. The cause is that a message thread (beta), the server-side conversation from `client.beta.messages.thread(...)`, uses passed objects without making copies.